A podcast-production tool is comparing two models on show notes. To keep the comparison even, the developer wants everything else to match the stored agent, including the inference geography pinned on it, and assumes that the pin follows along when only the model changes.

It does not. In Claude Managed Agents (beta, header `anthropic-beta: managed-agents-2026-04-01`), a session created with the `agent_with_overrides` form of the `agent` field takes `inference_geo` from the `model` override. A value given there is applied. Leaving `inference_geo` out of the override clears the agent's pin for that session.

The override below therefore runs without the pin:

```json
{
  "type": "agent_with_overrides",
  "id": "agent_abc123",
  "model": { "id": "claude-opus-5-6" }
}
```

To keep the pin in effect, the developer adds `inference_geo` to that `model` object beside `id`, with the same value the agent uses. The clearing is local to the session.